An advisor with about 100 clients keeps turning away referrals because his week is already full, and he wants to know whether automation could change that. Nevis, the Claude-powered AI platform for wealth management, expects the average advisor using it to save more than five hours per week. Over time, Nevis says, this should enable advisors to double the number of clients they serve, going from 100 to more than 200 while maintaining the highest levels of service. The time comes from routine work the platform automates, such as meeting notes, follow-up tasks and client emails. Both figures are Nevis's expectations. For firms, Anthropic's case study says this translates to growing assets under management while operations teams focus on higher-value client service instead of data entry.